**Help desk here. Our engineers revoked a leaked tunnel token, and people still report MCP errors in Claude Enterprise. What should I tell them?**

If it was a connect token (the credential a cluster or host uses to connect to an MCP tunnel), tell them that failures can continue briefly. Revoking blocks new connections, but the token's open ones end within about 5 minutes, or within 1 hour during an outage of Anthropic's token check. Until then, whoever holds the token can take requests meant for your MCP servers, and those requests can fail. The holder can't read them with only the token.

There is a second cause to ask the engineers about: each of your own clusters or hosts that used the revoked token stays disconnected until it gets a new one.